**Design note: the order of the six sections in AI Fluency for Scientists (beta)**

The Claude Academy course AI Fluency for Scientists (beta) is divided into six sections, each ending with something the learner has at hand.

*Lay the groundwork* comes first and deals with what happens before a scientist gives an AI any work. The learner plans how to collaborate with it and sets rules for what data to share.

*Give AI the context and goals it needs* follows because AIs tend to give generic answers unless they have context about the work. It shows how to make that context persist between sessions and supplies five experiments to try.

*Build good habits for working with AI* teaches seven habits that apply to any AI tool.

*Learn to work agentically* addresses a limit of chat: the user directs every step, so the AI saves time only while the user is present. The section ends with a tested skill that does part of the learner's work and an agent that reports on the learner's field weekly.

*Find the edge of Claude's evolving capabilities* gives a first-hand sense of how far AI can go today.

*Set benchmarks for the progress that matters to you* closes the course. New models come out often, and their public scores say little about one scientist's work. The learner therefore builds a personal benchmark (a standard, repeatable test for AI models) that tells in minutes whether a new model is better at that work, and decides in advance what to do when it is.